**So the agent in my Claude Managed Agents session stopped to wait for a tool result, and I figured I'd just type "never mind, skip that step" as a normal message. Allowed?**

Usually not. A session that stops with `stop_reason: requires_action` is waiting on your client and accepts only settle events, so a `user.message` sent at that point is rejected with a 400. The exception is a session that has async tools.

Resolve the pending call first. A custom tool's call takes `user.custom_tool_result`, and a call whose `evaluated_permission` is `ask` takes `user.tool_confirmation`. The usual queueing behavior, where events sent to a `running` or `idle` session are processed in order, doesn't cover a session sitting at `requires_action`.